**Why an MCP session can cross installs of a Claude Enterprise tunnel**

A session may begin through one cluster or host, and a later request for it may arrive at the other. This happens when a Claude Enterprise MCP tunnel runs two installs of its tunnel stack. Your MCP servers have to accept those later requests, and the routes have to match on both installs. The cause is how requests are delivered: they can go to any connected tunnel client, whichever install that client belongs to.